A primary color and an accent color are both assigned in the Desert Rose theme, which Anthropic publishes in the theme-factory skill of the anthropics/skills GitHub repository. The soft primary role goes to `#d4a5a5`, the color called Dusty Rose. For the earthy accent, the theme uses `#b87d6d`, which it names Clay.